**Q: I have an RBAC group ID. What are the read, edit and delete calls in Anthropic's Go SDK? I'm guessing edits go out as PATCH.**

Edits go out as POST. In the Anthropic Go SDK (anthropic-sdk-go), one RBAC (role-based access control) group lives at /v1/organizations/rbac_groups/{rbac_group_id}, and three methods on `client.Organization.RBACGroups` use that path. `Get` sends GET and returns `*anthropic.RBACGroup`. `Update` sends POST with an `anthropic.OrganizationRBACGroupUpdateParams` body and also returns `*anthropic.RBACGroup`. `Delete` sends DELETE and returns a different type, `*anthropic.DeletedRBACGroup`. Neither `Get` nor `Delete` takes a params struct; the context and group ID are enough.

```go
group, err := client.Organization.RBACGroups.Get(ctx, rbacGroupID)

// body: anthropic.OrganizationRBACGroupUpdateParams
updated, err := client.Organization.RBACGroups.Update(ctx, rbacGroupID, body)

deleted, err := client.Organization.RBACGroups.Delete(ctx, rbacGroupID)
```